A speechwriting tool prunes abandoned drafts from chat histories that contain Claude's reasoning blocks. It is deployed on Vertex AI and through Bedrock InvokeModel, and the developer expected to maintain a different flag name for each cloud.

Thinking block-binding controls, made up of `thinking.block_binding` and `input_transformations`, use one beta name, `thinking-binding-controls-2026-08-01`, on the Claude API, Claude Platform on AWS, Amazon Bedrock and Vertex AI. What varies is where it goes. Vertex AI and Claude in Amazon Bedrock take the `anthropic-beta` header:

```http
anthropic-beta: thinking-binding-controls-2026-08-01
```

Bedrock InvokeModel takes the `anthropic_beta` body field:

```json
{
  "anthropic_beta": ["thinking-binding-controls-2026-08-01"]
}
```

Microsoft Foundry is unconfirmed. The tool also keeps a strip-and-retry path, which is the fallback wherever the header is rejected.